# From repository to PyPI: how the Claude Agent SDK for Python is packaged and licensed

The Claude Agent SDK for Python, installed with `pip install claude-agent-sdk`, comes with the Claude Code CLI bundled. Two kinds of artifact are produced for the package: wheels, which are built packages, and a source distribution.

A contributor's machine and the project's release automation both create these artifacts, but with different reach. Locally, the script `scripts/build_wheel.py` begins by downloading the Claude Code CLI for the platform it is running on. It then bundles that CLI into the wheel, builds the wheel and a source distribution, and ends by checking the package with twine.

Publication is handled by a GitHub Actions workflow, `.github/workflows/publish.yml`. To create a new release, a maintainer triggers it manually from the repository's Actions tab. Where the local script fetches the CLI for one platform, the workflow builds platform-specific wheels for macOS, Linux and Windows, each containing the Claude Code CLI version specified for that release. It builds a source distribution too, and it publishes all of these artifacts to PyPI, the Python Package Index.

The legal terms for using the SDK are Anthropic's Commercial Terms of Service, found at https://www.anthropic.com/legal/commercial-terms. They apply to use of the SDK generally, including the case where a developer uses it to power products and services offered to that developer's own customers and end users. There is one exception: to the extent that a specific component or dependency is covered by a different license, as shown in that component's LICENSE file, that license covers it.